**Who wrote the summary decides whether recent thinking passes**

Two applications on `claude-fable-5-1` each shorten a long conversation and retain the last few turns. The first has the Claude API write the summary through compaction, a beta feature enabled by `compact-2026-09-04`, and the thinking in its retained turns can stay valid. The second writes the summary in its own code, and its retained thinking fails. Both results come from the prefix check, which models with preserved thinking use to compare old thinking blocks with the conversation that generated them. Only a summary authored by the API is accepted as a stand-in for the replaced messages.